# Cutover checklist: accounts and seats for a Claude Code migration to Claude Enterprise

Use this list before announcing that developers should switch Claude Code from Claude Console (API) to Claude Enterprise.

- [ ] **Provisioning is on.** If the Enterprise organization's SSO is login-only, a sign-in will not create an account and each user needs a manual invite. Enable SCIM (directory sync from the identity provider) or JIT (just-in-time) provisioning before sending developers to log in.
- [ ] **Seats are purchased.** A Primary Owner or Owner clicks the pencil icon under Seats, types the new counts, reviews, and confirms with "Upgrade." Added seats are prorated.
- [ ] **Group mappings exist.** For SCIM-provisioned users, group mappings assign seats automatically. Without a configured mapping, those users default to the highest-available seat tier, so set mappings if a different tier is intended.
- [ ] **Manual invites are sent where needed.** Click "Add member," or "Bulk add" for several people, enter the email address, pick the role (User, Admin or Owner), and send the invite.
- [ ] **Recent group edits have arrived.** Microsoft Entra syncs SCIM changes roughly every 40 minutes. To pull them in on demand, click "Sync" under Directory sync (SCIM) in Organization settings → Organization and access. Allow extra time, because a big sync may be slow.
- [ ] **Console access is kept for those who need it.** Membership in a Console organization and a Claude Enterprise organization can overlap. Leave the identity provider group mapped to the Console organization for any users who should retain Console API access.